The `sentry-cli` skill, part of the Sentry CLI plugin in the Claude marketplace, has a description that says when it should be used. The cases named are a user asking about viewing issues, events, projects or organizations, a user asking about making API calls, and a user asking about authenticating with Sentry. The skill itself is a guide to using Sentry's command-line interface.